A backend developer is staring at a fresh bug report in Slack and has other work due. He wonders how quickly an AI teammate could turn such a report into code that he can review.

Campfire, which builds an AI-native ERP (enterprise resource planning software) for finance teams, gives one data point. It appears in "The Claude Tag guide for startups", published by Anthropic on November 13, 2026. Claude Tag is used by adding @Claude to a Slack channel. A report came in at Campfire that some of its AI agent's finished answers weren't reaching users, and an engineer tagged Claude on it. Claude had a PR (pull request) open 21 minutes later, and it merged that afternoon.

The 21 minutes describes this single case at Campfire. The step that started it was tagging Claude on the report.